Reggie audits procurement contracts and has a habit of splitting each review into five or six short chats, worried that one conversation can't hold the whole stack.

In Claude Desktop on Claude for Government, some models offer a context window of roughly one million tokens (1M). The context window is how much conversation Claude keeps in view at once, and a token is about a word or part of one. When Reggie picks such a model, any new conversation or task he starts on it uses the 1M window.

Two caveats apply. In versions before 2.31226.0, the model is listed twice, so he should confirm the entry marked **1M context window** is selected. And until Claude summarizes earlier messages, longer conversations consume more of his allowance.